A Claude API request that gets refused is not passed to a second model automatically: it stops there. In the Anthropic PHP SDK, the caller sees `stopReason` set to `'refusal'`. A developer who wants another model to take over has to ask for that behavior explicitly. The feature that provides it is called refusal fallbacks, and it stays off until the application opts in.